`client.Post(context.Background(), "/unspecified", params, &result)` shows how the Anthropic Go SDK calls an undocumented endpoint. Four kinds of value work for `params`: an `io.Reader`, a `[]byte`, an object that `encoding/json` can serialize, or a "...Params" struct from the library. Four kinds work for `result`: a `[]byte`, an `*http.Response`, an object that `encoding/json` can deserialize, or a model that the library defines.

```go
var (
	params map[string]any
	result *http.Response
)
err := client.Post(context.Background(), "/unspecified", params, &result)
```